Upward of $12,000 and more than a week of work by a team of analysts is the traditional price of an M&A buyer list, per Anthropic's case study of the investment bank OffDeal; the AI alternative costs roughly $200 in compute. CEO Ori Eldarov also claimed it finds buyers that humans would be unlikely to uncover whatever their time or budget, since it can run through every combination of acquisition history, geography and sector programmatically. The tool he was describing is OffDeal's buyer sourcing agent, which runs on the Claude Agent SDK.